Not every platform attaches a workspace's encryption key by setting `external_key_id` in Terraform. On one of them, you apply `anthropic_external_key` with the Anthropic Terraform provider and then continue in the Claude Console, where you verify the key and attach it, a step that can't be undone. That platform is Claude Models on Google Cloud (Anthropic managed), and the procedure applies when your provider block uses it, whatever the location of the key.